**Q: My Worker from the claude-quickstarts Cloudflare demo is deployed and I have its URL. How does it get told that a session has started?**

Through a webhook that you register. In the Console, go to Manage → Webhooks and register the Worker's `workers.dev` URL for the event `session.status_run_started`. Do this in the same workspace as the self-hosted environment. The Console then issues a secret that begins with `whsec_`. Copy it and replace the placeholder you set during deployment by running the same Wrangler command again:

```sh
npx wrangler secret put ANTHROPIC_WEBHOOK_SECRET
```

That completes the webhook setup for the Cloudflare Worker self-hosted sandbox demo in anthropics/claude-quickstarts, and you can move on to creating a test session.